`ANTHROPIC_WORK_ID`, `ANTHROPIC_ENVIRONMENT_ID` and `ANTHROPIC_SESSION_ID` are the variables that `EnvironmentWorker.handle_item()` falls back to for IDs when it services one already-claimed work item in a Claude Managed Agents self-hosted environment. For the key, it tries the worker's own `environment_key` first and then `ANTHROPIC_ENVIRONMENT_KEY`. The per-session secret falls back to `ANTHROPIC_WORK_SECRET`. Because of these fallbacks, the method needs no arguments inside an `ant beta:worker poll --on-work` container.